`inference_geo` on the Claude Messages API takes one of two values, each suited to a different need. `"global"` is the default: inference may run in any available geography, which aims at optimal performance and availability. `"us"` narrows that so inference runs only in US-based infrastructure. The parameter is supported on Claude 4.6 and later models, and earlier models return a 400 error when it is present.